**Limiting the tools Claude can reach in a personal cloud environment**

Leaving a connector's host off the domain list doesn't cut Claude off from that connector in a Claude Code cloud environment you own. Traffic for the MCP connectors you've enabled goes by way of Anthropic's servers, so no entry in **Allowed domains** is needed for it. The way to reduce the tools available to Claude in those sessions is to switch off the MCP connectors that aren't required. Shared environments can behave differently.